Batch formatting with Claude means uploading several items together and stating that they should match, with an instruction like "use the same template, typography, and color scheme across all of these." Claude then applies consistent formatting to the whole set. The approach fits recipe cards, product sheets, team profiles and any collection where visual consistency matters. Claude can also take documents that started in different formats and give them one design, layout and structure, as when several family recipes become a cookbook with a table of contents page.